**Q: Setup steps for the Claude for Nonprofits plugin?**

Anthropic frames setup of the Claude for Nonprofits plugin as configuring Claude responsibly with security, governance, and context, and it names three tasks. An organization maps where its files and records live, teaches Claude how the organization writes, and tells staff what its AI policy allows. Giving Claude this context is the starting point before using the plugin's ready-made skills for marketing, hiring, fundraising, and donor relations. On data use, Anthropic states that the organization's data isn't used to train its models by default.